Uncommitted changes under a Claude Code plugin's directory get in the way of tagging a release, since a clean working tree there is required. A tag that already exists causes a refusal as well. The plugin is also validated, and if it sits within a marketplace checkout, its `plugin.json` version is compared with the marketplace entry's version for agreement. All of these checks come from `claude plugin tag`, which performs them ahead of creating the tag.